# Handoff checklist: shipping a feature with Claude Code Desktop

A team lead wrote this list for a new teammate who uses the **Code** tab of the Claude desktop app on a Team subscription.

**Before you begin**
- Connect the external tools we work in. Claude Code Desktop can connect to tools such as GitHub, Slack, and Linear.

**While you build**
- Run the dev server inside the desktop app, and our app opens in the Browser pane.
- Ask Claude to use the preview. It can look at the running app, test endpoints, read through logs, and iterate on what it finds.
- Use the Browser pane for external sites too when you need one.

**When a job is long**
- Send it to the cloud, where it carries on even if you close the app.
- If you misjudged the length and the session is already underway, move that session to the cloud.

**Once the pull request is open**
- Claude Code monitors the results of the CI (continuous integration) checks.
- It can fix failures automatically.

**For ongoing upkeep**
- Create scheduled tasks, which run Claude automatically on a recurring basis.
- Good candidates are a daily code review every morning, a weekly audit of dependencies, and a briefing that pulls from the tools you connected earlier.